Hana supervises a customer support floor and wants her company's internal app to let her be present in two escalation calls simultaneously. She asks the engineer who maintains the app's Zoom integration what it would take.

The engineer can point to the meeting-sdk reference on multiple meetings in the Zoom plugin, a partner-built Claude plugin in anthropics/knowledge-work-plugins. It says that being in two Zoom meetings at once typically requires two separate instances of the Meeting SDK client. Often it takes more separation than that: separate processes, separate browser contexts, or separate devices. The reason it gives is that in most SDK/client integrations, one Meeting SDK client instance is designed around one active meeting session at a time. The engineer's answer to Hana is that each call would typically get its own instance, and the two may also need to run apart from each other.